Claude Agent SDK serves as the primary agent framework for production workflows at Freedom Forever, a US residential solar installer. The system built on it submits permits on third-party utility and municipality websites and processes incoming permit emails in real time. It also connects to the company's custom CRM (customer relationship management system) for scheduling, task completion, file analysis and handoffs to humans. Anthropic's case study describes it as a single, unified framework powering automation across the business.